The On-Call Kit from Anthropic (anthropics/oncall-kit) lists its project status as reference code. A team that forks the repository owns the result: in the README's words, "Fork it and it becomes your team's code". The fork is not expected to stay in step with the original. As the team's playbooks grow, its copy is expected to diverge from the upstream repository.